**Q: When I read a role's permissions with the Anthropic Terraform provider, which ID fields tell me what each permission is attached to?**

That depends on the kind of resource. In the `anthropic_beta_rbac_role_permissions` data source (`anthropics/anthropic`, public beta), each item has a `resource` attribute, and the read-only String fields under `items.resource` are these:

| Kind | Fields |
|---|---|
| `connector` | `connector_id` |
| `connector_scope` | `connector_id`, `scope` |
| `connector_tool` | `connector_id`, `tool_name` |
| `organization` | `organization_id` |
| `all_connectors` | none |

`connector_id` is the ID of the connector the permission applies to, `scope` is the OAuth scope the permission names, and `tool_name` is the published name of the connector tool. `organization_id` holds the organization's UUID.